The LunarCrush plugin, according to its listing in the Claude marketplace, gives access to "comprehensive social analytics and market intelligence." That coverage spans four kinds of subject: companies, brands, stocks, and cryptocurrencies. The listing says this access comes through LunarCrush's AI-data platform.